Funding, acquisitions, launches and executive changes from the last 30 days are what Claude looks for when it searches the web for `"[company name]" news` during account research. That search runs only if the user requests news or external context, or if Common Room's data on the account is sparse (few properties, no activity, no scores). Rich Common Room data means no web search. The rule is Step 4 of the Common Room plugin's account-research skill in Anthropic's knowledge-work-plugins repository.